Marta runs a small ceramics company and spends her day jumping between a chat window, where she thinks through problems with Claude, and the system where her stock counts, orders and production runs are kept. She wants to stop copying numbers from one to the other.

Her stock system is Katana Cloud Inventory, which is inventory management software for product businesses. It has a listing in the plugins section of the Claude marketplace, under the tagline "Run inventory, orders and production in Katana from Claude." The listing says that bringing Katana into Claude lets a business run stock, orders and production on live data, without switching apps. Because the data is live, Marta would be working from what Katana currently holds instead of an exported copy. To start, she opens the listing and uses its "Add to Claude" link.